**What exactly happens, step by step, when a Claude Haiku 5.5 thinking block reaches the API from the wrong account?**

"Wrong" here means an account that didn't produce the block and isn't linked to the one that did. The API receives the request, drops the thinking block before the model gets it, and lets the request succeed. Claude Haiku 5.5 answers without that earlier reasoning, and no error tells you so.

Code that stores conversations and replays them through a different account is exposed to this. One example is a service that serves several customers from a single conversation store. Since a successful response doesn't prove that the reasoning got through, prevent the problem up front by replaying each conversation through the account that produced it.